**Why would anyone put Claude Code in a CI/CD pipeline? Ours already runs scripts fine.**

Scripts handle the deterministic work well, but some pipeline steps need judgment: triaging a flaky test, writing the changelog, working out why a build broke. Traditionally those steps waited for a human. The CI/CD play in the AI-native SDLC playbook runs Claude Code non-interactively inside the pipeline to take them on.

Two other plays have to be in place first: AI in the PR review loop, and hooks as approval gates. The order matters because the gates need to exist before automation starts speeding anything through them.